The `weather` skill and routine is an optional part of Anthropic's On-Call Kit (anthropics/oncall-kit), whose default is status on demand in the channel. Installing it adds a standing one-page report compiling open incidents, build health, merge-queue stats and deploy lag. Each cycle first runs a fast check of whether a report is due, frequent while a page-severity incident is open and hourly when quiet, and exits if it is not time yet. An agent that re-investigates and posts on every cycle is explicitly out of scope.